A site reliability engineer at a logistics company is tired of copying alert text out of Slack into a separate chat window at three in the morning. He wonders whether the assistant could simply be present in the channel where the alerts arrive, and whether his company's subscription would allow it.

What he is describing is Claude Tag: @Claude living in a team's Slack channels. Anthropic's On-Call Kit (anthropics/oncall-kit), a reference implementation that puts Claude in a team's incident channel, has a guide to getting Claude Tag ready, TAG-SETUP.md.

On the subscription question, that guide states that Claude Tag is available on Claude Team and Enterprise plans. His first step is to confirm that the company's Claude organization is on one of those two plans, and then to ask an Owner of the organization to provision it.